`02-breakouts/_shared/tool_library.py` is the shared tool library in Anthropic's agent-sdk-workshop repository. This Python file ships with 19 tools built on the Agent SDK, grouped into categories that a workshop breakout selects in its `config.py`. The set is not fixed. When an agent needs a capability that none of the 19 tools provides, the developer writes a new tool directly in this file and registers it there alongside the existing ones.